**Tally plugin for Claude**

Tally is a plugin listed in the Claude marketplace, at claude.com/marketplace/plugins/tally. Its tagline is "Create beautiful forms". The plugin is meant for creating Tally forms faster with AI, and its listing opens its description with the sentence "Create Tally forms faster with AI." The page carries an "Add to Claude" link and names the tools that the plugin provides.